Priya is automating mail for a property management office. She has three questions about each tenant message (what it concerns, how urgent it is, which date it mentions) and wonders whether one script may consult AI several times and act on each answer.

The listener design in the email-agent demo, part of the Claude Agent SDK demos at anthropics/claude-agent-sdk-demos, allows that, and the demo calls the design "recursive". Priya writes a listener, a TypeScript file that responds to email events. The listener calls `context.callAgent()` to spawn a Claude subagent. The subagent returns a structured response validated against the schema she supplied, and her code makes its decisions from that response. The cycle repeats as needed, because any listener can spawn multiple agents.

She should note that the demo's finance example labels its `callAgent()` option "when callAgent is implemented".